**When exactly should I append Claude's response to the history in an async tool loop?**

*For years I've appended the assistant message the moment it arrives. Is there any reason to change that?*

Yes, once your loop holds wait calls. With async tools on the Claude Messages API, a loop may leave a `wait` call unanswered for minutes while background work runs. If you store the response first and an error occurs during that hold, `messages` contains a `tool_use` block with no result.

Avoid this by storing a response only after each of its calls has a result. Do the hold, build every `tool_result`, and then append the response followed by the results. An error during the hold then can't leave a call unanswered in the history.